Changing the way buyers judge a category so that your strengths count for more is one way to compete without inventing a new market. Another is to accept the recognized criteria, compete head-on and execute better. A third is to take ownership of one particular segment, use case or audience. The competitive-brief skill in Anthropic's marketing plugin names these moves, in order, reframing the existing category, winning the existing category, and niching within the category.